The math reference of the `k12-lesson-plan-creation` skill, part of Claude for Teachers, sets a priority order for clarifying questions. When key information is missing, Claude is told to ask about (1) grade level if missing, (2) topic if missing, (3) curriculum if not inferable and (4) state if not inferable. Everything else is to be inferred. Three defaults are applied silently: a 45–60 minute lesson, universal access design, and CCSS as the standards framework. When a state has been detected in the conversation, that state's framework overrides CCSS.